An integration that begins calling another group of Claude Compliance API endpoints may need a scope its current credential lacks. Suppose the credential holds only `read:compliance_user_data` and now has to call the Activity Feed, which accepts `read:compliance_activities`. The way forward is a new key that includes the missing scope, since there is no way to add one later. Scopes are fixed at creation for every Compliance Access Key.